Tools such as esbuild, workerd and rolldown function inside the ecosystem test projects of the Anthropic SDK for TypeScript because their prebuilt binaries arrive as `optionalDependencies`. A setup that counts on a `postinstall` is not something a project there can use, since dependency lifecycle scripts stay off during the lockfile install and during the SDK tarball install. The runner disables them with `--ignore-scripts` and its equivalents.